`Domains.Get`, `Domains.Update` and `Domains.Delete` are beta methods under `client.Beta.Organization.ClaudeTag.Bundles` in the Anthropic Go SDK. All three receive a `domainID` string and address `/v1/organizations/claude_tag/bundles/{bundle_id}/domains/{domain_id}`, with GET, POST and DELETE in that order. `Get` and `Update` give back `*anthropic.BetaClaudeTagBundleDomain`. `Delete` gives back `*anthropic.BetaClaudeTagDeletedBundleDomain` instead.

```go
client.Beta.Organization.ClaudeTag.Bundles.Domains.Get(ctx context.Context, domainID string, params anthropic.BetaOrganizationClaudeTagBundleDomainGetParams) (*anthropic.BetaClaudeTagBundleDomain, error)
client.Beta.Organization.ClaudeTag.Bundles.Domains.Update(ctx context.Context, domainID string, params anthropic.BetaOrganizationClaudeTagBundleDomainUpdateParams) (*anthropic.BetaClaudeTagBundleDomain, error)
client.Beta.Organization.ClaudeTag.Bundles.Domains.Delete(ctx context.Context, domainID string, params anthropic.BetaOrganizationClaudeTagBundleDomainDeleteParams) (*anthropic.BetaClaudeTagDeletedBundleDomain, error)
```